The network dropped just after a billing analyst's script sent an insert to Redshift, and she can't tell whether it ran. Sending it again might add the rows twice. The Amazon Redshift Data API has a guard for this, described in the reference that ships with the redshift plugin in Anthropic's claude-tag-plugins repository. `ExecuteStatement`, the action that runs SQL, accepts `ClientToken`, an idempotency key of 1–64 characters. A retry with the same token within 8 hours returns the original statement `Id` instead of running the statement a second time.

The retry has to carry the same token as the first attempt, so her script should set one from the start and reuse it:

```json
{
  "ClusterIdentifier": "my-cluster", "Database": "dev", "DbUser": "me",
  "Sql": "...",
  "ClientToken": "c2f0...-idempotency-uuid"
}
```